**Q: Just checking: even with Stripe, Xero and the rest hooked up, invoice-chase still waits for my OK before it sends anything?**

Yes. The invoice-chase skill in Anthropic's Small Business plugin has a reference file, `v2_sources.md`, covering additional accounts-receivable sources, meaning the ledgers and payment processors that show what customers owe. That file brings more invoices into scope but leaves the approval gate as it was. Under its list of what doesn't change, it tells Claude: "Nothing sends without explicit approval, one batch at a time". The approval comes from the business owner, it must be explicit, and it is given batch by batch.